Not every built-in tool call in a Claude Managed Agents session executes in the same place. With a `self_hosted` environment, shell commands and file operations are handled by a worker that you operate, but searching the web and retrieving a URL still happen on Anthropic's servers, just as they do for a `cloud` environment. The two tools that always run on Anthropic's side are `web_search` and `web_fetch`, both part of `agent_toolset_20260401`.